Tomorrow morning, Andre meets a couple who are ready to sell, and the first thing they will ask is how much to ask for their home. He wants a number grounded in what nearby houses actually sold for.

What he needs is a CMA, which means pricing a home from the sales around it. The Turbooffice plugin for Claude has a skill named cma that runs one in TurboOffice. The plugin's marketplace listing gives two sample requests: "run a CMA on 117 Terrace Dr" and "what should we list the Loridans house at?" The first names the analysis and an address, and the second simply asks the pricing question about a house. Andre can phrase his request to Claude either way, substituting the couple's property.